Listing the versions of whichever Claude Managed Agents agent comes first in `ant beta:agents list` requires its ID as a clean string. If the `ant` CLI prints nothing but one unquoted ID per line, `head -1` grabs the first and a variable carries it to the next command. `xargs` works on such output too. The flags that produce it are `--transform id --raw-output`:

```bash
FIRST_AGENT=$(ant beta:agents list --transform id --raw-output | head -1)
ant beta:agents:versions list --agent-id "$FIRST_AGENT" --format jsonl
```